**How similar must two requests be to share a cache entry?**

Nearly identical is not enough. A Claude Messages API request reuses cached input only when everything up to the cache breakpoint, the end of the cached portion, matches a recent request byte for byte. The comparison uses a hash of the request prefix, built from the tool definitions first, the system prompt next and the message history last, which correspond to the fields `tools`, `system` and `messages`. This prefix hashing is how prompt caching decides between a hit and a miss.